To show what a page or no-page decision rested on, Anthropic's On-Call Kit has each paging-log entry state both the numbers and the rule. The numbers are the measurement, its duration and the threshold; the template's example is an error rate of 3.4% sustained for 7 minutes against a threshold of >2% for 5 minutes. The rule is the paging-table row that tripped or an exemption, such as "deploy window 10:00–10:20 — exempt". In the anthropics/oncall-kit template, the numbers go in the Values field and the rule goes in the Clause field.